# Fast mode after switching from Claude Opus 5.5 to Claude Fable 5.2: questions and answers

**Can `speed: "fast"` stay in my requests?**
It depends on where they run. Fast mode is enabled in Messages API requests with `speed: "fast"`. Keep that setting only on a platform or hosting option where fast mode is listed as available for the model you are moving to. The Claude API supports it for Claude Fable 5.2. Wherever the target model isn't listed, take the setting out.

**What about Claude Managed Agents?**
Remove `speed: "fast"` there.

**How does Claude in Microsoft Foundry handle it?**
Foundry is the exception. For deployments hosted on Anthropic, fast mode has its own model ID. Drop `speed: "fast"` and direct requests to a `claude-fable-5-2-fast` deployment.

**Is the `fast-mode-2026-02-01` beta header required?**
No. Fast mode on Claude Fable 5.2 works without it. Requests on the Claude API that continue to send the header keep working.

**Why do my cost and latency figures need a new baseline?**
Two things shift. Fast mode for Claude Fable 5.2 costs $16 USD per million input tokens and $80 USD per million output tokens, against $8 USD and $40 USD for Claude Opus 5.5 in fast mode. Separately, `effort`, the parameter that controls thinking depth, defaults to `high` on Claude Fable 5.2 and to `medium` on Claude Opus 5.5. Leaving it unset therefore raises it one level. Specify `effort`, repeat the effort sweep on your evals, and measure again.

**Does my existing capacity carry over?**
Look at your rate limits first. The two models are limited separately, and every tier gives Claude Fable 5.2 lower token limits than Claude Opus 5.5.